After every site meeting, a construction project coordinator named Tomás revises a status document that his team keeps in SharePoint and saves a new set of notes to OneDrive. He would like Claude to make those changes in place, so that he doesn't have to copy text over himself.

Claude can do this through the Microsoft 365 connector once its write tools are turned on. Write tools let Claude take actions instead of only reading and searching, and for files this means creating or updating them in OneDrive and SharePoint. Revising the status document is an update, and saving the fresh notes creates a file. Tomás needs a Team or Enterprise account, and his organization must complete two approvals: a Microsoft Entra administrator consents to the updated permission set, and an admin turns the tools on.